**Scanning and In review: check before contacting Anthropic**

**Scanning** and **In review** are statuses in the Claude directory's developer portal that mean Anthropic acts next and nothing is waiting on the developer. A developer should look at the status before getting in touch about a submission. When a message to Anthropic is needed, it should include the listing's name, the organization it was submitted from, and the status that the portal shows.